Ski resorts license a guest-concierge bot whose vendor is adding Amazon Bedrock as a second route to Claude. The design note says to copy the header that marks each resort on the Claude API, `anthropic-user-profile-id`, into the Bedrock requests.

Bedrock expects the ID in a different place. The resort's user profile ID, its `uprof_` value, goes in a top-level `user_profile_id` field of the request body instead of the header. Only some Bedrock models and endpoints take that field, and sending it elsewhere can return a 400, so the vendor should add it only where it is supported.

Bedrock doesn't have the `/v1/user_profiles` endpoints. Profiles are created in a Claude API organization or one on Claude Platform on AWS, and the AWS account must be linked to that organization before an ID is sent. A successful Bedrock response doesn't confirm that the ID matches a profile.